A solo developer making a podcast show notes tool gets an error telling him to contact an IT administrator he doesn't have. His code runs in a Claude Managed Agents cloud sandbox with `limited` networking (beta, header `managed-agents-2026-04-01`), and one Claude API call returns status 403 with:

```
Access restricted by network policy. Contact IT Administrator.
```

The Claude API returns this text for restricted calls from a `limited` sandbox that fail with 403 and are not covered by the more specific messages for vault, vault credential, memory store, memory or memory version requests. Since the error comes from the Claude API, adding hostnames to `allowed_hosts` does not fix it. He should keep `limited` networking and move the call out of the sandbox.